**A teammate told me that calling Claude from C# means writing my own `HttpClient` wrapper. Is that still necessary?**

No. Anthropic publishes an official C# SDK for the Claude API, and a single command run in your project folder adds it to a .NET project:

```bash
dotnet add package Anthropic
```

The package name and the root namespace match. The class you make requests through is `AnthropicClient`, and it lives in the `Anthropic` namespace, so one `using` line brings it into scope:

```csharp
using Anthropic;

AnthropicClient client = new();
```

If you are starting from an empty folder, run `dotnet new console` first so that a `.csproj` exists, then add the package, edit `Program.cs` and start the app with `dotnet run`.